A chess-coaching app's developer has one constant in his config, a wait time, and uses it for everything related to the record of Anthropic staff viewing his Claude Platform data. He can't decide whether it should be measured in hours or days.

He needs two values, because Access Transparency has two separate delays.

The first follows activation. After Access Transparency turns on for a workspace, it starts recording within 2 hours.

The second applies to every record. An `anthropic_access` event, which shows that someone at Anthropic viewed your data, can arrive in the Compliance API Activity Feed up to 2 business days after the access it records.

The 2-hour figure tells him when recording has begun. The 2-business-day figure tells him how long an event for a given moment might still show up, so a feed that is empty today isn't yet final for yesterday.